So that later legal plugins can skip the company questions, the first plugin a user sets up from Anthropic's anthropics/claude-for-legal repository records the answers in a shared company profile. When no such profile is found, Claude asks those questions, saves the replies using the template `references/company-profile-template.md` from the plugin root, and lets the user know that the other legal plugins will read the file. This behavior is specified in the `cold-start-interview` skill of the legal-builder-hub plugin.